**Case Studies: Two Bugs Caught by Claude Code's Code Review**

When Anthropic announced Code Review for Claude Code in March 2026, it described two pull requests (PRs) in which the tool's agents caught bugs that are easy for people to miss.

**Case 1: the one-line change.** Inside Anthropic, an engineer made a one-line change to a production service. It looked routine, the kind of diff that normally gets a quick approval. Code Review flagged it as critical because the change would have broken authentication for the service. Anthropic noted that this failure mode is easy to read past in the diff but obvious once pointed out. The problem was fixed before merge, and the engineer later said they wouldn't have caught it on their own.

**Case 2: the bug next door.** Anthropic's second example came from early access. The PR was a ZFS encryption refactor in TrueNAS's open-source middleware. Code Review surfaced a pre-existing bug in adjacent code: a type mismatch that was silently wiping the encryption key cache on every sync. Anthropic described it as a latent issue in code the PR happened to touch.

**The wider numbers.** Anthropic runs Code Review on nearly every internal PR. It reported that 54% of its PRs now get substantive review comments, up from 16% before. Over months of internal use, findings appeared on 84% of PRs with over 1,000 lines changed (7.5 issues on average) and on 31% of PRs under 50 lines (0.5 issues on average). Engineers marked fewer than 1% of findings incorrect.